**Seeing what entity resolution does to recall**

Entity resolution collapses name variants into one canonical node, and its effect on the score shows only when the same entities are measured before and after it. The Python notebook in the Claude Cookbook's knowledge graph guide prints both figures for each labeled article. Recall after resolution goes up under two conditions: the resolver's canonical name equals the gold name exactly, or the scorer's alias map recognizes it. The "after" set is built by looking each extracted name up in `alias_to_canonical`, with `norm` then applying the alias map.

```python
resolved = {
    norm(alias_to_canonical.get(e["name"], e["name"]))
    for e in raw_entities
    if e["source_doc"] == doc_title
}
```